A Claude Console key cannot authenticate Claude Desktop on 3P to Claude Platform on AWS. The API key has to come from the AWS Console, where it is generated under Claude Platform on AWS. The Admin Console does not offer this setting, but it can be set in an MDM profile or the local configuration file, or returned from a bootstrap server, as the string `inferenceAnthropicAwsApiKey` ("AWS API key", since 19.9903.0).